An engineer building a customer-support agent asks a connected MCP server which instruction packs it offers and gets nothing back. A colleague has already sent her the address of a refunds pack on that same server, so she suspects a bug.

It need not be one. In SEP-2640, the MCP Skills Extension proposal (created 2026-04-23), a server whose skills (directories with a `SKILL.md`) are numerous, generated or otherwise unenumerable may return an empty or partial listing. The proposal's illustrative, non-normative client-side Python wrappers cover both cases:

```python
skills = await client.list_skills()               # calls skills/list, paginating; may be empty
entry = await client.get_skill(
    "skill://acme/billing/refunds/SKILL.md")      # calls skills/get, listed or not
```

`list_skills()` calls `skills/list` and handles pagination. `get_skill()` calls `skills/get` with a URI and works whether or not the skill appeared in the listing, so she can fetch the refunds entry directly from the address she was given.